**I assumed pasting the manifest URL into the admin center is the cleanest way to deploy Claude for Microsoft 365 for our Claude for Government users. Is that right?**

Upload the file instead. The manifest, the small XML file that tells Office where to load the add-in from, is served by your Claude for Government host at this address:

```text
https://<claude-for-government-host>/office/manifest-fedstart.xml
```

Open that address in a browser (GCC High and DoD tenants append `?officecdn=gcch` or `?officecdn=dod`), save the file, and upload the saved copy in the Microsoft 365 admin center. Uploading means Microsoft's service doesn't have to reach your Claude for Government host. The advice applies whether you deploy from **Settings > Add-ins** or from **Integrated apps**. The add-in is in early access in Claude for Government.